**Q: My deploy script updates a Claude Managed Agents agent through the Java SDK, then logs `agent.version()`. It keeps printing the old number. What am I missing?**

You are reading the object from before the update. `client.beta().agents().update(...)` in the beta Managed Agents API returns the updated agent object, and the new version is on that return value. Capture it and call `version()` on it:

```java
var updatedAgent = client.beta().agents().update(agent.id(), AgentUpdateParams.builder()
    .version(agent.version())
    .system("You are a helpful coding agent. Always write tests.")
    .build());
System.out.println("New version: " + updatedAgent.version());
```

The `agent` variable describes the version you passed into the params. Because an agent is immutable per version, an update that changes it creates a new version, and `updatedAgent.version()` is the value your script should log.